**Asker:** First week on the job, so bear with me. The office network sends outbound traffic through `proxy.example.com` on port 8080. Where do I tell the Anthropic Java SDK about it so my Claude API requests go that way?

**Expert:** You have two places. With no extra code, the client uses whatever proxy settings the JVM has, such as the `-Dhttps.proxyHost` flag. If you would rather set it in the program, give the builder's `proxy()` method a `java.net.Proxy` that holds the hostname and port:

```java
import com.anthropic.client.AnthropicClient;
import com.anthropic.client.okhttp.AnthropicOkHttpClient;
import java.net.InetSocketAddress;
import java.net.Proxy;

AnthropicClient client = AnthropicOkHttpClient.builder()
    .fromEnv()
    .proxy(new Proxy(Proxy.Type.HTTP, new InetSocketAddress("proxy.example.com", 8080)))
    .build();
```